**Worked Example: Building a Prospect List with the Lusha Plugin for Claude**

Lusha's listing in the Claude marketplace suggests this prompt for its B2B contact plugin:

> "Find 20 VP of Engineering contacts at Series B companies in New York, and tell me who raised funding this quarter."

**Before asking.** The user signs in once. No API key is needed, and the plugin works with every Lusha plan, including Free.

**The first half of the prompt** is a prospect search. Lusha finds people by title, seniority, department and location, at companies filtered by industry, headcount, revenue, technographics (the technologies a company uses), funding and intent. In this prompt, "VP of Engineering" describes the person's title, "New York" supplies a location and "Series B" concerns funding.

**The second half** asks about a buying signal, which is a dated event that helps a user time outreach. A funding round is one such signal, and because each signal has a date, a question about "this quarter" can be asked. Other signals include hiring surges, headcount changes, job changes and leadership moves.

**Revealing contacts** uses Lusha credits. The cost of each reveal is displayed first, so the user knows the price before a credit is spent.

**Keeping the list.** Results can be saved to a Lusha workspace table, which the user's team can reopen later.

**Contacting the prospects** is outside what the plugin does. Lusha does not send messages, and it does not add anyone to sequences.